A video editor at a nonprofit wants to pull a short recording out of Zoom so she can cut it into a fundraising reel. The organization's volunteer developer offers to script the retrieval and asks which request fetches the recording itself.

In the Zoom Clips API, that request is the only operation under the Download tag. The Clips reference in the partner-built Zoom plugin for Claude lists it this way:

```
GET /clips/{clipId}/download   Download a clip   downloadClip
```

He substitutes the clip's identifier for `{clipId}`. The operation ID is `downloadClip`, beginning with a lowercase letter, unlike `GetClipById`. That other operation, `GET /clips/{clipId}`, is summarized as "Get a clip" and is a separate entry under the Clips tag. The base URL is `https://api.zoom.us/`, and the reference says to look up the exact scopes on the Zoom API Hub operation page before implementation.